A C# loop that prints `t.Thinking` from each `ThinkingBlock` may print nothing when the model is Claude Sonnet 5 or later, Opus 4.7 or later, or Fable or Mythos 5/5.1/5.2. The cause is the default display setting on those models, which is omitted and returns empty thinking text. Getting the text requires opting in. With the Anthropic C# SDK, that means setting `Display = Display.Summarized` on the `ThinkingConfigAdaptive` object in `MessageCreateParams`:

```csharp
Thinking = new ThinkingConfigAdaptive { Display = Display.Summarized },
```